The Code Droid is a product from Factory, the company that builds AI systems called Droids for software engineering. It can take a ticket from a project management system such as Jira or Linear, work on the task, and create a pull request that implements the requested feature or fix. Anthropic's case study on Factory lists it alongside the Review Droid, which automates code review.